Consider a team whose product sends requests to Claude under the team's own organization credentials, with no plan for users to log in with Claude accounts or for customers to pay through their own Claude organizations. Regular Claude API authentication covers this team's needs. Registering a Claude Platform OAuth app, part of a service that is in beta, is unnecessary for calling Claude this way.